**When a competition problem is too hard, I'd take no answer over a confident fake proof. I heard that the Math Olympiad plugin for Claude is meant to hold back in that case. True?**

That matches what the plugin's listing in the Claude marketplace on claude.com says. The description of Math Olympiad ends with the phrase "Calibrated abstention over bluffing." To abstain is to decline to give an answer, and calibrated abstention means that the choice to decline tracks how well supported the answer is. Bluffing is the alternative: presenting a solution with confidence that it hasn't earned. The listing states this preference for a plugin built to solve competition math such as IMO, Putnam and USAMO problems, alongside its adversarial verification of proofs.